# Troubleshooting: my Claude Code mod isn't loading

**Symptom.** A mod, which is a plugin that runs code inside Claude Code, does nothing on a machine where an organization deploys managed settings.

**First step.** Start a session with `claude --debug` and read the debug log, which records why a mod was refused or didn't load. It has refusal lines for `allowManagedHooksOnly`, for `disableAllHooks`, and for the built-in guard's `allowManagedModsOnly` option. The guard's line reads:

```text
refused by cc-plugin-sec-default: mods are limited to your organization's by policy (allowManagedModsOnly)
```

An earlier line reports that the mod's hooks module `loaded`, so keep reading until you reach the refusal.

**The mod is off, but your settings hooks, status line, and `/goal` work.** This fits `allowManagedModsOnly`, which refuses users' own mods so that none of their hooks run and leaves those other customizations alone.

**The hooks in your own settings files are blocked as well.** `allowManagedHooksOnly` has that effect. Under it, only the organization's mods and the mods built into Claude Code load. `disableAllHooks` also turns off settings hooks, so use the log to tell the two apart.

**Claude Code rejects a flag at startup.** `disableSideloadFlags` refuses `--plugin-dir`, `--plugin-url`, `--agents`, and `--mcp-config`. It also prevents a mod that Claude wrote during a session from loading.

**`AGENTS.md` support works while your mod doesn't.** That is expected. It comes from a mod built into Claude Code, and none of these four settings affects built-in mods. Each built-in mod is controlled by a switch of its own.